**Decision guide: choosing an advisor model in Claude Managed Agents**

In Claude Managed Agents (beta), the advisor is the model that a session's primary thread consults mid-turn, set through `advisor` in the agent's `multiagent` block. The agent's own model limits which advisors are valid, so start from there.

**Is the agent on Claude Fable 5.2 or Claude Mythos 5.2?** Only two advisors are accepted: `claude-fable-5-2` and `claude-mythos-5-2`. When you move an existing agent to either model, set the advisor's `model` to one of these as well.

**Does your client have to display the advice?** Advisors come in two kinds. A plaintext advisor delivers text that the client can read, and a redacted advisor lets only the agent read it, server-side. A plaintext advisor such as `claude-opus-4-8` is valid only for an agent whose own model is `claude-opus-4-8` or below. Client-readable advice is unavailable for agents on these models, which pair with redacted advisors only:

- Claude Opus 5 and later
- Claude Sonnet 5.5 and later
- Claude Fable 5.2 and Claude Mythos 5.2
- Claude Fable 5.1 and Claude Mythos 5.1

**No special requirement?** Claude Opus 5.6, `claude-opus-5-6`, is the default pick. It is the redacted kind, so the client sees `[{"type": "redacted"}]` while the agent gets the advice.

Whatever you select, the general rule applies: the advisor meets a minimum capability bar and is at least as capable as the agent's model, with equal models permitted. Saving the agent triggers this validation, and an invalid pair returns a 400. The valid pairs follow the executor-advisor table that governs the advisor tool on the Messages API.